**Q: I've used Anthropic's client SDKs for a long time. Is Claude for Foundation Models basically the Swift version, where I build Messages API requests myself?**

It isn't. Claude for Foundation Models, a beta Swift package, is not a general-purpose Messages API client. Its public surface has two parts. The first is the provider conformance that lets Apple's Foundation Models framework use Claude as a model. The second is the set of types that configure that provider and report on it, such as `ClaudeLanguageModel`, `ClaudeModel`, `AuthMode`, `ClaudeServerTool`, and `ClaudeServerToolActivity`. You talk to Claude through Apple's `LanguageModelSession`. If you need direct access to the Messages API in another language, the Client SDKs are the tool for that.